Corporate development teams build their own DCF (discounted cash flow) models, yet they still need market context to frame a possible bid. S&P Global's tear-sheet skill (anthropics/financial-services) supplies that context without attempting a formal valuation. For a public target it is mandatory, and whenever the tools return valuation multiples it has to be shown. When space runs short, the Ownership Snapshot (Section 7) is dropped ahead of it. This part of the Corporate Development tear sheet is called Valuation Context.